Confidence that one's problem is well chosen and rigorously planned is presented as the most important result of a structured problem-selection process. The reasoning offered is that picking the right problem is the work in science with the highest leverage, and that the effort put into systematic planning "pays dividends for years." These are the stated views of the Meta-Framework, Skill 9 of the scientific-problem-selection skill, which is part of the bio-research plugin in Anthropic's knowledge-work-plugins GitHub repository.